**Q: Where do the child standards show up when a Learning Commons Knowledge Graph lookup returns a parent, and which level does the lesson get built on?**

When a standard returned by the tool `find_standard_statement` has children, they arrive in that standard's `subStandards` array. The `k12-lesson-plan-creation` skill, from the GitHub repository anthropics/k12-teacher-skills, doesn't fix one level in advance. Its instruction is to use whichever is most relevant to the user's request, which can be the standard itself or one of its sub-standards. This rule belongs to the skill's procedure for resolving a standard, which applies to all subjects.